A restored customer-managed encryption key brings the Plugins API back to normal for a Claude Enterprise organization. Reads and lists again return `display_name`, `description`, `manifest_version`, `release_notes`, and `components`, the five version fields that were `null` because they are encrypted with the key. Archive downloads and served-version changes no longer fail with `cmek_key_disabled` or `cmek_key_network_blocked`. Deletes of library-marketplace plugins also stop failing because of the key.